**Keeping shared plugins current after every merge**

Dmitri maintains the plugins that a game studio distributes to its writers and designers through claude.ai. He changes them often, and he planned a calendar reminder to ask an admin for a refresh each Friday. He also began reading about how to configure a GitHub webhook by hand.

Neither is necessary for a repository on github.com. Organization plugin sync has a **Sync automatically** setting, offered in the **Sync from GitHub** dialog in **Organization settings**. While it is on, the marketplace (the synced repository of plugins) syncs every time someone pushes to the default branch. Claude creates the webhook on the repository itself, so Dmitri doesn't add it in GitHub.

He only needs to ask the Owner who adds the repository to confirm that **Sync automatically** is on before selecting **Create**.